Checking only `pyproject.toml` can miss support for Python 3.9 declared elsewhere, which matters because version 1.x of the `anthropic` Python SDK needs Python 3.10 or later. A CI matrix may test 3.9, a `Dockerfile` may build on it, and `tox.ini`, `noxfile.py` or `.python-version` may name it. The search terms that expose this 3.9 floor are `py39`, `3.9`, `python-version`, `python_requires` and `requires-python`.

```bash
rg -n -F "py39" tox.ini noxfile.py
rg -n -F "3.9" Dockerfile .python-version
```